"How much will it cost to test all of these?" asks the finance lead at a podcast company, looking at 200 episode transcripts meant to check a Claude-powered show-notes generator. The developer multiplies a rough word count by a token price on a sticky note and is about to send the figure.

That figure is a token guess, and token guesses are routinely off by 3-10×. A cost estimate for running an eval of a Claude application (test inputs, run through the app, with each output graded) should be grounded in at least one measured run. The developer gets approval for a small paid pilot, runs a transcript through the real generator, and reads `usage`, the token counts reported for the Claude API call. The number sent to finance is then scaled up from those measured counts.